"Start import" and "Get started" are the two entry points for a memory import in Claude's legacy memory experience, which a small number of Team and Enterprise organizations still use. "Start import" is in the **Memory** section of **Settings > Your Claude**, or of **Settings > Capabilities** in the older Settings layout. "Get started" is on the "Import memory to Claude" card on the home screen. Either one opens the import flow, an experimental feature available on the web and Claude Desktop.